Earlier turns in a cached Claude API conversation should be resent exactly as they first went out. That includes per-request text that is now out of date, such as a status line appended to a previous user turn. Claude's prompt cache matches the request prefix byte for byte, so updating or deleting the old line alters the prefix and invalidates all content after it. The current status line goes at the end of the newest user turn, and the older ones stay where they are.